**Comparing the Salesforce and HubSpot Logging Examples for Zoom Co-Browsing**

The partner-built Zoom plugin in the anthropics/knowledge-work-plugins repository includes a Form Completion Assistant use case. It describes using the Zoom Cobrowse SDK so that a support agent can see a customer's form and guide the customer through it in real time, a practice called co-browsing. The use case gives two examples of recording such an assistance session in an outside system.

The Salesforce example updates a lead. Its `logFormAssistance` function writes four custom fields:

```javascript
async function logFormAssistance(leadId, sessionData) {
  await salesforce.leads.update(leadId, {
    Form_Assistance_Date__c: new Date(),
    Assistance_Duration__c: sessionData.duration,
    Form_Completed__c: sessionData.completed,
    Agent_Id__c: sessionData.agentId
  });
}
```

The HubSpot example instead creates an activity for a contact:

```javascript
await hubspot.contacts.createActivity(contactId, {
  type: "cobrowse_assistance",
  timestamp: Date.now(),
  properties: {
    form_type: "loan_application",
    duration: sessionDuration,
    completed: formCompleted
  }
});
```

| | Salesforce | HubSpot |
|---|---|---|
| Target | Lead (`leadId`) | Contact (`contactId`) |
| When | `Form_Assistance_Date__c` | `timestamp` |
| How long | `Assistance_Duration__c` | `duration` |
| Outcome | `Form_Completed__c` | `completed` |
| Only in this example | `Agent_Id__c` | `type`, `form_type` |

Both examples capture the time of the session, its duration and whether the form was completed. Only the Salesforce version stores the agent's ID, and only the HubSpot version stores the kind of form.

Completion is also the subject of the first benefit that the use case claims. It reports abandonment dropping from 35% to 8%, completion time dropping from 15 to 8 minutes (47% time saved), a 75% reduction in submission errors, and a customer satisfaction (CSAT) score of 4.7/5.